Because the agent in Cowork, Anthropic's agentic desktop application, runs inside a VM, a shell command meant to open a file won't reach the browser on the user's side. That is why the productivity plugin's dashboard is opened by the user, who finds `dashboard.html` in their file browser after Claude says it is ready. The instruction not to use `open` or `xdg-open` for this appears in the `start` skill of Anthropic's productivity plugin.